**Q: Claude Opus 4.5 is behind one of our Managed Agents, and I'd like it to spend fewer tokens mulling things over. Which setting shrinks its thinking allowance?**

There isn't a setting for that allowance. On Claude 4.5 models, such as Claude Opus 4.5 and Claude Haiku 4.5, Claude Managed Agents uses extended thinking, the mode in which Claude thinks against a token budget. Managed Agents fixes that budget, and you can neither lower it nor raise it.

A Messages API request behaves differently: there, extended thinking is `type: "enabled"` with a required `budget_tokens` value that you choose, and the mode is deprecated. An agent has no `thinking` field, so `budget_tokens` has nowhere to go. The fixed budget applies only to Claude 4.5 models; agents on other models get adaptive thinking.